Configuring a Claude Code plugin to use a Model Context Protocol (MCP) tool requires that tool's full name, such as `mcp__plugin_asana_asana__asana_create_task`. A developer can look the name up in Claude Code, along with every available MCP server, the tools belonging to each server, and their schemas and descriptions. The plugin-dev toolkit's tool-usage reference names one command for this lookup:

```bash
/mcp
```